**Which HTTP method removes a pending org invite?**

*I assumed I'd POST to some cancel or revoke route to withdraw an organization invite in the Claude API. What's the URL?*

Use the HTTP method DELETE rather than POST, and send it to the invite's own URL. The Claude API's Delete Invite endpoint, one of the beta organization endpoints, is reached at:

```
DELETE https://api.anthropic.com/v1/organizations/invites/{invite_id}
```

Replace `{invite_id}` with the ID of the invite you want gone, for example `invite_015gWxCN9Hfg2QhZwTK7Mdeu`. The call is for an invite that is still pending. In curl, the method is set with `-X DELETE`.